Lucía manages suppliers for a restaurant group. She has Claude reading her contract folder already, and now she wants it to also complete the web form on the group's purchasing site. She isn't sure what links Claude to her browser.

Browser work in Cowork, a workspace in Claude, goes through Claude in Chrome, and it needs to be set up before the task starts. First, Lucía installs Claude in Chrome. Next, she opens Settings > Connectors and turns on the Claude in Chrome connector. Finally, inside her Cowork session, she selects it from the Connectors menu. Enabling it in Settings and selecting it in the session are separate steps, and she does both. She also logs into the purchasing site beforehand. With that done, Claude can fill the portal's forms as part of the same session.